**Q: Does `SKILL.md` go straight into `.claude/skills`, or does it need a folder of its own?**

It needs its own folder. When a Claude Managed Agents (beta) session mounts a GitHub repository, discovery matches one pattern at the repository root: `.claude/skills/<skill-name>/SKILL.md`. Each skill is a directory sitting immediately inside `.claude/skills`, with `SKILL.md` inside it.

```
.claude/skills/code-review/SKILL.md   (discovered)
.claude/skills/SKILL.md               (not discovered)
```

The second path is missed at session start because no skill directory surrounds the file. To fix it, create a directory for the skill, such as `code-review`, move the file into it, and commit. Then start a fresh session, since the scan happens only once per session, at the beginning.